The P&L narrative example in the month-end-prep skill of Anthropic's Small Business plugin lists the qualities that make its sample monthly profit-and-loss summary work. The first item reads "Opens with the headline number, not a preamble". In the sample, written for a small candle maker about March 2024, the headline number is net income, and it appears in bold in the very first sentence alongside the change from February.